**Browser login or cloud credentials for Claude Code in a container**

Two authentication paths exist for Claude Code inside a development container (dev container), and the provider determines which applies. Cloud provider credentials are used when the provider is Microsoft Foundry, Amazon Bedrock or Google Cloud's Agent Platform. A browser sign-in with a Claude or Anthropic Console account is used when the provider is Anthropic. Either way, you reach the authentication prompt by opening a terminal in the rebuilt container and running `claude`.